Code Review for Claude Code, the service that analyzes GitHub pull requests and posts findings as inline comments, supports repositories hosted on a self-hosted GitHub Enterprise Server (GHES) instance. GHES uses its own setup flow, separate from the steps for github.com repositories, and the guide "Claude Code with GitHub Enterprise Server" contains the full instructions. Code Review is available on Team and Enterprise plans and isn't available for organizations with zero data retention enabled.